Do the messages from the last request have to be resent when a Claude message thread is rebuilt after hitting its token trigger? They don't, even though the API didn't store them. Suppose that request delivered `tool_result` blocks: they are covered, along with the rest of the conversation, by the summary in the `compaction` block that threshold compaction (beta `compact-2026-01-12`) returned, and the new thread starts from that block.